A real-estate listings site has a Node backend written in TypeScript. Agents paste in property notes, Claude turns them into descriptions, and the developer wants to measure each submission first. She found a Python example and is unsure how the method is spelled in her language.

In the Anthropic TypeScript SDK, the Claude API's token counting endpoint is called with `await client.messages.countTokens({model, messages})`. The method name is camelCase, unlike Python's `count_tokens`, but the result field keeps its underscore: `.input_tokens`.

```typescript
const model = "claude-opus-5-6";
const messages = [{ role: "user", content: propertyNotes }];
const resp = await client.messages.countTokens({ model, messages });
console.log(resp.input_tokens);
```

Here `client` is her SDK client and `propertyNotes` is the pasted text. Counts are model-specific, so `model` should hold the ID that writes the descriptions.